**How the Anthropic SDK nests middleware**

A middleware in the Anthropic SDK is code that runs before the HTTP client sends a request and again after the response arrives. Written as a function, it receives the outgoing request and the next handler. Whatever precedes the call to that handler is its "before" code, and whatever follows is its "after" code.

When several middleware are registered, registration order decides execution order, and each one wraps the one registered after it. The first middleware is therefore the outermost layer: it is the earliest to see the request and the last to see the response.

Take a Python client with two middleware functions that you have defined, one that logs and one that times:

```python
from anthropic import Anthropic

client = Anthropic(middleware=[logging_middleware, timing_middleware])
```

Logging comes first in the list, so it wraps timing. The four pieces of code run like this:

1. Logging, "before" code
2. Timing, "before" code
3. Timing, "after" code
4. Logging, "after" code

The HTTP client sits at the center of this nesting, between steps 2 and 3. That position holds even if you supply your own HTTP client when you create the SDK client. A request reaches the custom client only once every middleware has finished its "before" code, so swapping the HTTP client is not a way around middleware.

Middleware added for a single request follows the same nesting. In all SDKs other than C#, the added middleware goes after the middleware that the client already has, which makes it the inner layer. The C# SDK works differently: you give that request a whole new list of handlers, and they run in list order.